Under async tools, the application is the active party on the Claude Messages API. The feature, stable on select models such as Claude Fable 5.1, lets a slow call be answered at once and completed later, and it assigns four jobs to your code. It runs the slow work. It maintains its own record of the calls still running. It performs the waiting. Finally, it sends each `tool_result` block when that result is ready.